The Email Marketing for GoHighLevel plugin, listed in the Claude marketplace, reaches further than its name suggests. Its listing says that users get all MakeBox tools for GoHighLevel, not only the ones for email campaigns. The listing puts the total at more than 700 actions, covering contacts, conversations, calendars, deals, workflows, invoices, social posts, AI agents and more.